Certificates expire and private keys can be stolen, so someone has to guard the keys and renew the certificates on schedule. In a Claude Enterprise MCP tunnel, that someone is the customer organization, which secures the TLS private keys and swaps in a new server certificate and a new certificate authority (CA) in time. Anthropic's matching duty is the check: it confirms that the proxy's server certificate validates against the organization's CA before requests go out. This split belongs to the tunnel's shared responsibility model.